**Q: I'm new to the effort setting. My app has Claude read sources and write briefings. Which level should I test first?**

Effort, set with `output_config.effort` on Claude models that expose it, scales thinking and tool-call depth. For research and knowledge work like yours, `medium` is a strong candidate. In Anthropic's runs it matched the accuracy of `high` for noticeably less money, and `high` bought nothing measurable over it.

Test `low` as well. It gave up a few points of accuracy and took a third to a half off cost per task. Lower effort is also faster.

These results are directional, and the curve differs by model and by workload. Run your own sample requests at each level, in separate sessions, and compare accuracy against cost.